**Streaming tool input from the Claude API with `eager_input_streaming` on. The string just stops mid-array. Why?**

Look at the response's stop reason. With fine-grained tool streaming, which `eager_input_streaming: true` enables, tool input flows to you unbuffered as Claude writes it. If the response ends with the stop reason `max_tokens`, a parameter can be cut off partway, and what you have accumulated is incomplete input.

When that happens, you have a choice: retry the request with a higher `max_tokens` value, or repair the partial input. In both cases, keep the JSON parse guarded, because a string truncated in the middle of an array will not parse as valid JSON.